**Inspecting, filtering or logging sandbox HTTP traffic with your own proxy**

An organization may want to log the requests that sandboxed commands make in Claude Code, look inside HTTPS traffic, or apply custom filtering rules. It can do this by replacing Claude Code's built-in HTTP proxy with its own. The trade-off is that the custom proxy takes over filtering, and traffic routed to it is not checked against Claude Code's domain lists and does not trigger Claude Code's network prompts. The settings key that makes the switch is `sandbox.network.httpProxyPort`, for example `{"sandbox": {"network": {"httpProxyPort": 8080}}}`.